A chess-coaching agent analyzes a student's tournament history but never comments on the games at the end of the list. The developer wrote a function that returns every game, move by move, as one long block of text, and no error shows up anywhere.

That function is a custom tool, and the agent runs on a self-hosted Claude Managed Agents server. There, long text in a custom tool result is cut without warning, so the final games can be dropped silently.

Make the custom tool return only what the agent needs. The developer can filter inside the function, for example by opponent, opening or date range, and send back the handful of relevant games instead of the whole archive.